For a playful workshop demo, a coding club organizer named Felix wants the messages in the Claude Desktop app's Code tab to sit slightly crooked, like sticky notes on a wall.

The `rotate` property handles the tilt. It's part of the message `style` object that a Claude Code mod, a kind of plugin, passes to `$.theme.set`. Its value is the number of degrees to tilt a message, from `-3` to `3`. Felix can set it on `UserMessage` (his messages) and `AssistantMessage` (each block of text in Claude's replies), but not on `Text`, `Heading`, or `ToolUse`:

```javascript
const style = {
  UserMessage: { rotate: 2 },
  AssistantMessage: { rotate: -2 },
}
```

He should run the demo from the Code tab on Claude Code v2.1.329 or later, since the terminal, VS Code extension, and mobile app show messages without the style.